**The `_meta` field of MCP requests**

`_meta` carries the standard per-request fields of a Model Context Protocol (MCP) request such as `tools/call`. In protocol version 2026-07-28, two entries are mandatory on every request: `io.modelcontextprotocol/protocolVersion` and `io.modelcontextprotocol/clientCapabilities`. A third, `io.modelcontextprotocol/clientInfo`, holds the client's identity, and clients should include it unless they are configured not to. The block sits inside `params`:

```json
"_meta": {
  "io.modelcontextprotocol/protocolVersion": "2026-07-28",
  "io.modelcontextprotocol/clientInfo": {
    "name": "example-client",
    "version": "1.0.0"
  },
  "io.modelcontextprotocol/clientCapabilities": {
    "elicitation": {}
  }
}
```